The Enterprise plan includes a setting that turns Claude on or off for an individual Slack channel. Because of that setting, limiting Claude Tag (the Claude app that works in Slack channels) to approved channels needs an Enterprise plan. The plan is required in addition to the general prerequisites for Claude Tag, not in place of them.